Copies of prompts and responses have to be accounted for during a Bedrock rollout. Until a customer connects an Amazon S3 bucket of their own, Amazon Bedrock keeps those copies in AWS-managed storage. That interim setup is something other than Enterprise Frontier Safeguards (EFS): the beta feature becomes live on Bedrock only after the customer's bucket is connected.